**Three questions about an environment-variable credential**

Which environment variable does a vault credential use, in which part of an outbound request is its secret value substituted, and on which outbound hosts? The Anthropic Terraform provider (public beta) answers these with `secret_name`, `injection_location` and `networking`, in that order. The three attributes are grouped in the `anthropic_beta_vault_credentials` data source under `items.auth.environment_variable`.

```text
items.auth.environment_variable
  secret_name         # variable name
  injection_location  # where in the request
  networking          # which outbound hosts
```